**There's no per-user endpoint in the Usage and Cost Analytics API. How do I get one row per person like `user_usage_report` gave me?**

Group by actor and filter to users. An actor is the identity behind a request. On either endpoint of the beta Usage and Cost Analytics API (`/v1/organizations/analytics/usage` or `/v1/organizations/analytics/cost`), add:

```
group_by[]=actor&actor_types[]=user_actor
```

That combination replaces the legacy Claude Enterprise `user_usage_report` and `user_cost_report`, both of which return one row for each user.

The `actor_types[]` filter is what limits the output to people. If you drop it, the response also contains rows for identities that aren't users, plus a row with `actor: null` that collects usage not attributed to anyone. Code that assumes every row has a user would need to handle those cases.